The approval page in Sign in with Claude, the beta feature for using a Claude account in other apps, lists what an app is asking for before anything is shared. "Confirm your identity" covers an ID that only this app gets, plus when and how the user last logged in to Claude. "Share your email address" covers the address and whether it's verified. "Share your name" covers the full name on the account. A fourth item gives ongoing access, so the app can check the current name and email later, until the user unlinks it or the access expires. Users approve at every sign-in.